An industrial equipment maker generates full service manuals overnight with Claude Sonnet 4.6. Each manual is too long for one response, so the developer requests it chapter by chapter and stitches the parts together, then fixes the numbering that drifts between them.

A higher output cap on the Message Batches API lets one request produce much more. On March 30, 2026, the ceiling on `max_tokens`, the parameter that limits output length, rose to 300k on that API for Claude Opus 4.6 and Claude Sonnet 4.6. The developer submits the manuals through the Message Batches API and includes the beta header `output-300k-2026-03-24`. The raise was announced for batches and for those two models. It is meant for longer single-turn outputs: long-form content such as these manuals, structured data, and large code generation tasks.